**Q: What claims go in the JWT I sign for MCP client credentials? I can't tell what the issuer and subject should be when there's no user.**

Both hold your client ID. A JWT assertion, the signed token that a client presents as proof of identity in the OAuth Client Credentials extension for the Model Context Protocol (MCP), typically includes five claims:

- `iss`: the client ID, as the issuer.
- `sub`: the client ID again, as the subject being authenticated.
- `aud`: the authorization server's issuer identifier, which is the `issuer` value from its metadata, as the only value.
- `exp`: the expiration time.
- `iat`: the issued-at time.

Don't put the token endpoint URL in `aud`, because RFC 10070 disallows it.